**Binder Gauntlet Route B**

Route B is the cluster route of Binder Gauntlet, a plugin in Anthropic's anthropics/life-sciences GitHub repository for designing and checking de novo miniprotein binders. Claude Code continues to hold the design loop, as it does in Route A, the single-GPU route. Exactly one thing differs between the two. Every GPU step listed in `steps.md` turns into a single batch job, and the Claude Code session writes that job, submits it with `kubectl` or `sbatch`, waits for it to finish and reads the result back.